**What the "format" prompt does after a document is chosen**

The "format" prompt in the example CLI of Claude Academy's Introduction to Model Context Protocol (MCP) course runs once the user selects a document, as in `/format plan.md`. At that point the system sends the complete prompt to Claude. The prompt carries two things: the formatting instructions and the document ID. Claude then uses the available tools to fetch the document's content and process it.